After an investigation output such as a memo or summary, the lawyer chooses what happens next from a set of options tailored to that output. Claude is told to begin from five defaults (draft the X, escalate, get more facts, watch and wait, something else), described as "a starting point, not a lock-in". This closing menu is the next-steps decision tree in the internal-investigation skill of Anthropic's employment-legal plugin, in the claude-for-legal repository.